A network rule approved manually by someone holding the OpenShell gateway certificate stays in force for a while in the openshell-policy design (anthropics/claude-quickstarts). It remains live on the Claude Managed Agents session's sandbox up to that session's next work item. At that point it is caught by the step that proves the gateway's reported policy for the sandbox, `agentpolicy verify-sandbox`.